Missed bugs cost a stock-charting vendor more than compute does, so its yearly sweep of a huge codebase should favor accuracy over price. Claude Fable 5.2 working alone, one session per part of the code, fits that goal.

It posted the top mean F1 (a score balancing defects caught against false reports) on Anthropic's defect-search benchmark, run on Claude Managed Agents on November 3 to 4, 2026, before the model's release:

| Effort | Mean F1 | Cost per run |
| --- | --- | --- |
| `low` | 0.866 | $357 USD |
| `medium` | 0.877 | $378 USD |
| `high` | 0.909 | $563 USD |

At all three levels it beat Claude Opus 5.5 alone at `medium` and at `high`, for between 1.5 and 2.8 times the cost. The vendor would pick `high` for the best score, or `low`, which scored 4.3 points lower for 37% less.